`request-id` is the response header that carries the Anthropic request ID on Claude Platform on AWS. It is the secondary of two IDs on each response, and it is the one to give Anthropic support. The primary ID is the AWS request ID in `x-amzn-requestid`. AWS CloudTrail indexes that value, which makes it the right choice for investigations in AWS tooling and for cases opened with AWS support.